A museum is digitizing thousands of handwritten catalog cards with an agent. Nearly every step is routine: read a card, normalize a date, write a record. The few decisions about how to group and structure the collection shape everything after, and the inexpensive model sometimes gets them wrong.

Claude's advisor tool, in beta behind the header `advisor-tool-2026-03-01`, is built for long-horizon agentic work of this shape, where most turns are mechanical and an excellent plan is crucial. Coding agents, computer use and multistep research pipelines are typical cases. A faster, lower-cost model, the executor, does the work. Mid-generation it can consult a higher-intelligence model, the advisor, which reads the conversation and returns a plan or course correction. The executor then continues.

On the Messages API, the museum adds a tool of type `advisor_20260301` to the request's `tools`. Results depend on the task, so it should evaluate on its own cards.